While auditing an old codebase with Claude Code, a security consultant named Leila has Claude hand part of the job to a subagent, a helper that works on a delegated piece of the task. Safeguards stop the subagent partway through. She wants to know what guidance the main Claude session receives next, and whether it is pointed toward picking up the stopped work on its own.

Claude Code 2.1.319 changed what Claude is told after safeguards stop a subagent. It is now told to retry with a narrower prompt or to tell the user, instead of doing the work itself. The instruction therefore offers two paths: another attempt with a more limited prompt, or a report back to Leila. Taking over the subagent's work directly is no longer what Claude is told to do.